**When Claude won't produce a file or run code in a unified conversation**

Claude can normally return finished, editable files such as spreadsheets and presentations in the unified Claude experience, which merges chat and Claude Cowork on Pro, Max, and Ultra plans and on Team and Enterprise plans with **Chat and Cowork unified** enabled. File creation and code execution are both unavailable in one kind of conversation there: an incognito chat. Incognito mode itself remains usable, but a task that needs a file or code doesn't fit in it.